Monthly Claude API credits on a Claude Team plan can be illustrated with a five-seat team. With three Standard seats and two Premium seats, the team receives a pooled $260 a month. If it adds one more Premium seat, the credits for the next cycle rise to $360, since the pool is calculated from the seats on the plan whenever credits are deposited. The pool is capped at $500.